Lena, a QA tester, hit a crash in a Model Context Protocol (MCP) SDK and asked an AI tool to write up the bug report. It returned several screens of headings, speculation and repeated summaries. She is tempted to paste all of it into a new issue with a note saying that AI wrote it.

The note would not rescue the issue. The MCP AI Contribution Policy prohibits opening overly verbose AI-generated issues that have not been edited by a human, whether or not the AI use is disclosed. The project treats such issues as spam, and they can result in a ban from the `modelcontextprotocol` organization and its community spaces, up to a permanent one. Lena should edit the report down herself before filing it and disclose the AI assistance that went into it.